A Claude API token count request (`POST /v1/messages/count_tokens`) can fail with HTTP status 400 and an error code that concerns tools. The status alone does not tell these errors apart, since three tool-related codes share it. The field `error.details.error_code` in the response body names the exact one: `tool_reference_unresolved`, `tool_name_conflict` or `available_tools_limit_exceeded`.